Darnell develops a Model Context Protocol (MCP) client inside a customer-support tool. He has started sketching logic to guess whether a server hung up on purpose or the network simply broke, planning separate code paths for each.

Under SEP-1699, created on 2025-10-22 for the MCP Streamable HTTP transport, the client handles both cases the same way. When a server disconnects a server-sent events (SSE) stream, the client interprets the disconnection as it would a network failure and attempts to reconnect. Darnell can route a server-side close into his ordinary reconnection path, using the last recorded event ID as `Last-Event-ID` and respecting any `retry` field the server sent to set the waiting time. SEP-1699 records the design as accepted; the current MCP specification and its changelog give the authoritative requirements.